The standard setup for offering Enterprise Frontier Safeguards (EFS) to customers, in beta, prepares your organization in three steps that are done a single time: accept the terms, connect your bucket, and create your workspaces. Two platforms have their own instructions. Amazon Bedrock has a separate guide that covers both applying for EFS and setting it up. Claude Models on Google Cloud (Google managed) replaces the standard steps with the Google Cloud setup steps for platforms.